Rolled-back releases of self-hosted Claude Managed Agents start from their old values files or Compose directory. After an agent identity key change or leak, those may hold or name an earlier signing key. If they do, replace it with the key in use and its files before rolling back. Match `published_key_files` to the settings in use at the same time, because the old list can return a leaked key to your key set.